The baseline agreement check for a train/test split compares the mean score of an eval's train cases with the mean of its held-out test cases before any changes are made. The two should agree within noise. Where they do not, re-draw the split ahead of round 1 of the hillclimb, the iterative loop that improves a Claude API prompt or configuration. A random split still lets the analyzer, which reviews train cases for fixes, focus on the failures inside train.